**Q: Claude used to hop into worktrees for me, and now Claude Code won't let it use `EnterWorktree`. All I changed was a setting about writes. Related?**

If the setting was `permissions.blockWritesOutsideWorkingDirectories`, yes. Its main job is making the `Write`, `Edit`, and `NotebookEdit` tools refuse paths outside your working directories, but it has a second effect: once it is on, Claude Code either removes the `EnterWorktree` and `ExitWorktree` tools or refuses calls to them.

The key exists in Claude Code v2.1.314 or later, and a `true` in any loaded settings file applies. To lift the block entirely, take the key out of every settings file that sets it and restart Claude Code.